**Running agent sandboxes on a cluster the team already operates**

A platform engineer at a logistics company runs every internal service on Kubernetes. Her team has started building with Claude Managed Agents and wants the agents' sandboxes to run on that same cluster. She has been sketching her own manifests and a container image by hand, and she wonders whether anything ready-made exists.

The sandboxes component of the `anthropics/anthropic-cli` repository fits this need. Its version 0.1.0, dated 2026-11-06, added three pieces for running Claude Managed Agents self-hosted sandboxes on Kubernetes: a Helm chart, a dispatcher and a sandbox image. Helm is a package manager for Kubernetes, and a chart is its installable package. Instead of writing deployment files and an image from scratch, she can start from the Helm chart, dispatcher and sandbox image that version 0.1.0 introduced.